**`thread_already_continued` on my own retry**

*My streamed continue request lost its connection, I resent it, and the Claude API answered `thread_already_continued`. Did I break the thread by retrying?*

Resending the same continue request is the standard first step when a stream drops before `message_stop` on a message thread (beta, header `message-threads-2026-08-12`). The API can reject that retry because the connection may have died while the server was still generating the response or after it saved the response. On `thread_already_continued` or `thread_continue_in_flight`, replay: send your exact copy of the full conversation in a new create request. That replay is safe.

One exception: after a dropped stream with a strict tool or a JSON output format, don't continue the thread; start a new one. The SDK thread helper doesn't retry the continue request after a dropped stream.